`anthropic` is the package name of the Anthropic Python SDK. It is installed with `pip install anthropic`, or with `%pip install anthropic` inside a notebook cell. Once the package is imported, calling `anthropic.Anthropic()` builds a client for the Claude API:

```python
import anthropic

# Reads ANTHROPIC_API_KEY from the environment
client = anthropic.Anthropic()
```

The constructor is called with no arguments here because the client reads the API key from the `ANTHROPIC_API_KEY` environment variable.